A freelance developer named Tobias is quoting a job for a furniture retailer that wants Zoom Cobrowse on its support site. He knows the software can arrive through a CDN (content delivery network) or through the npm package manager, but he cannot tell what to ask the client before picking one.

Three questions come from the Cobrowse SDK skill of the partner-built Zoom plugin for Claude, published in Anthropic's knowledge-work-plugins repository. The skill says the right method depends on architecture and lists the factors to choose by:

1. How much control over the user interface (UI) is needed.
2. Whether the retailer hosts its own agent experience.
3. What deployment and CSP (Content Security Policy) constraints apply.

Tobias can send those three items to the retailer's technical contact, collect the answers, and weigh CDN against npm with them in hand.